**Q: Can I skip the agent object in Claude Managed Agents and just hand a model and system prompt to the session call? I'm on PHP.**

No. A session needs an agent that already exists, so the minimal flow in the PHP SDK has two steps, both under the SDK's `beta` namespace. First, `$client->beta->agents->create(...)` builds a reusable, versioned agent that holds `model`, `system` and `tools`. Second, `$client->beta->sessions->create(...)` starts a session that references that agent.

Agents are persistent. Create yours once during setup, store the ID it returns, and pass that ID to every later session. Keep `agents->create` out of the request path. A session can override the agent's model, system prompt or tools for that session only, using the `agent_with_overrides` form of `agent`, but the agent still has to exist first.